**Which `id` to continue from**

Suppose a conversation on the Claude Messages API has produced three responses, and each follow-up pointed at the response before it. The first two `id` values have been used and cannot be continued a second time. Only the third, the newest, is valid as `previous_message_id` in `"thread": {"type": "continue", "previous_message_id": "<previous response id>"}`. This one-continuation-per-`id` limit is the append-only rule of message threads, a beta feature.